**Q: We're building a moderator panel next to a Zoom meeting in our web app. What methods promote people, remove them and let in the waiting room?**

The Zoom Meeting SDK Web Client View exposes these as host controls on `ZoomMtg`. According to the Zoom plugin for Claude, `makeHost` and `makeCoHost` assign roles by `userId`, and `withdrawCoHost` removes a co-host. To remove a participant, call `expel`. `putOnHold` puts someone on hold and takes a flag named `bHold`. `admitAll` admits everyone from the waiting room and needs only an empty object.

```javascript
ZoomMtg.makeHost({ userId });
ZoomMtg.makeCoHost({ userId });
ZoomMtg.withdrawCoHost({ userId });
ZoomMtg.expel({ userId });
ZoomMtg.putOnHold({ userId, bHold: true });
ZoomMtg.admitAll({});
```